**Before I add the VistaPrint plugin to Claude, I'd like to see exactly which tools come with it. How many are there, and what are they called?**

The VistaPrint plugin's page in the Claude marketplace lists 16 tools. In the alphabetical order the listing uses, they are:

```
add_to_cart
configure_product
create_document
edit_document
get_document
get_price
list_projects
product_details
refine_product_selections
remove_asset_background
render_preview
request_product_selection
search_assets
search_products
search_templates
upload_asset
```

Three of the names begin with search (search_assets, search_products and search_templates), and three end in document (create_document, edit_document and get_document). The plugin itself is listed under the tagline "Create custom printed products" and is added with the "Add to Claude" button.